Claude Haiku models are positioned in Anthropic's financial services guide to building autonomous AI agents as providing "lightning-fast responses" for high-volume, cost-sensitive applications. The guide gives customer support and document processing as examples. It makes this statement about Haiku models as a group, without naming a version, and presents them next to Claude Sonnet and Claude Opus models as options for different use cases and performance requirements.